**Comparison: Orion, Salesforce and Wealthbox in Claude for Financial Advisors**

A CRM is the system in which an advisory firm keeps its client records. Three quotes in Anthropic's announcement of Claude for Financial Advisors, its suite of connectors and skills for advisors, deal with bringing CRM or relationship data into Claude. The data, tasks and boundaries below are the claims made in those quotes.

| | Data brought to Claude | Tasks named | Boundary stated |
|---|---|---|---|
| Orion | A firm's portfolio and CRM data, through Orion's plugin for Claude for Financial Advisors | Meeting prep, follow-up drafts, pipeline review | Within the firm's existing permissions and controls |
| Salesforce | Client relationships that firms have built on the platform | None listed; the relationships "travel with the advisor" | Within permissions and controls already in place |
| Wealthbox | Client context built up in Wealthbox over years | Preparing for meetings, handling follow-up, drafting communications | Everything stays connected to the CRM |

Orion's statement is the only one of the three that pairs portfolio data with CRM data. It shares with the Salesforce quote an emphasis on leaving a firm's current permissions in force. The Wealthbox quote stresses continuity instead, saying that the work remains tied to "the CRM their practice runs on."

Availability also differs. Anthropic names Orion and Wealthbox among the partners that the advisor plugin works with, which advisors can choose to connect during guided setup. Salesforce appears in the list of connectors that were already available in Claude, alongside Microsoft 365, DocuSign and Box.